To keep two jobs from colliding over one shared style notebook, the developer of a furniture-catalogue writer built a lock that makes each job wait its turn. The queue now crawls on busy days.

The collision comes from how self-hosted Claude Managed Agents mounts memory stores. A store's path under `/mnt/memory/` is derived from its name, so two sessions on one host would need the same path and cannot mount the same store simultaneously. The SDK worker (`EnvironmentWorker` in Python, TypeScript or Go) refuses a work item when that path already exists.

Giving each session its own sandbox avoids the conflict automatically, with no lock: a poller on the host starts a fresh container per work item, and each container has its own writable `/mnt/memory`. Parallel sessions see each other's changes after both have synced. Claude Platform on AWS and Claude Models on Google Cloud (Anthropic managed) lack self-hosted memory stores.